**Our customers are split: we hold the bucket for some, and others brought their own. Does our review team cover Safety Cases for both groups?**

Only the first group. With Enterprise Frontier Safeguards (EFS), the bucket holder does the reviewing. Where your platform holds a customer's bucket, your team follows the Safety Case review process. Where a customer holds their own bucket, that customer reviews their own Safety Cases, and you can't respond to those cases.

Your role as point of contact doesn't change with the bucket: you are still the contact for Safety Cases for all of your customers. Avoid sending them to the Enterprise Frontier Safeguards FAQ for answers, because that FAQ doesn't cover a company that gets EFS through a platform such as yours.